Hours back each day is what physicians told KPMG they could gain from a tool that turns patient conversations directly into clinician notes, KPMG's Todd Lohr said in November 2026. The capability he meant is ambient listening, and he stressed that clinicians stay firmly in the loop when it is used. Lohr paired this example of AI's benefit with a caution: AI can also bring security and safety challenges and will be misused by some for nefarious reasons, which is why he said the industry must create a responsible, safe, and secure deployment framework.